**Q: We already ship `managed-settings.json` for Claude Code. Do I need to roll out a second file just for a couple of instructions? I tried adding them to a project's settings and nothing happened.**

No second file is needed. The `claudeMd` key lets you place managed CLAUDE.md content, meaning your organization's instructions for Claude, directly inside `managed-settings.json`:

```json
{
  "claudeMd": "Always run `make lint` before committing.\nNever push directly to main."
}
```

If your test used this key in the project's settings, that explains the result. Claude Code honors `claudeMd` only in managed and policy settings. Setting it in user, project, or local settings has no effect. For instructions that belong to a single repository, commit a project CLAUDE.md instead.